`kms:CreateKey` and `kms:PutKeyPolicy` are the AWS permissions needed to set up Claude customer-managed encryption keys (CMEK) with AWS KMS. The first allows creating AWS KMS keys, and the second allows setting their key policies. A network condition applies on the AWS side as well: any IP restriction on AWS KMS access must allow Anthropic's outbound IP addresses.